Sign-in for Claude Desktop with Claude for Government takes place in each user's default browser, not inside the app. The browser on every device consequently needs access to three destinations: the Claude for Government host, the Claude for Government sign-in service, and the agency's identity provider. The sign-in service is a separate host, and the agency's Anthropic representative provides it.